**Does Anthropic add a fee when Claude refuses a request or when I fall back to another model?**

No. On Claude Platform, neither refusals nor fallback carry a charge of their own. A refusal is a request that the model declines, and fallback means sending that request to a different model for an answer. Some refusals are billed and some aren't. When one is billed, it costs what any other request would cost, at the model prices of whichever model ran it. If Claude Opus 5.5 declines a request and the refusal is billable, you pay ordinary Claude Opus 5.5 rates, with no surcharge. These billing rules are the same on every platform.